**Q: Given a tool permission event from Claude Code, how do I find which API response asked for that tool? Some of my events have a `request_id` and some don't.**

That `request_id` is the link. On the `claude_code.tool_decision` OpenTelemetry event, it is the request ID of the API response that contained the tool call, or that contained the Code Mode code that made the call. Use it to join the call to that response's API events.

The attribute requires Claude Code v2.1.310 or later, so check the version first when it is missing. On a recent enough version, it is still absent in two cases: the response had no request ID, or no API response contained the call or its code.